An invoice-processing startup tracks its clients by nickname in a CRM, and it splits its Claude traffic across workspaces. Its developer wants to learn which clients can be offered zero data retention (ZDR), and asks what to gather first.

Claude Platform's eligibility check for end customers (a platform's own customers) applies to certain models and has several prerequisites. Three of them concern this startup's data and setup:

- **Legacy ZDR**, which is needed if traffic is separated by workspace, as it is here.
- **A list of end customers** that gives each company's legal name and primary domain. Nicknames have to be replaced with those two details.
- **A user profile** for every end customer that will be marked.

The startup also needs suitable credentials, and it gets Anthropic's eligibility list only after accepting the Platform Zero Data Retention terms.